**If I rename the Notion server in Field monitor to something like `team-notion`, does anything else in the file need to follow?**

Yes, one line in `tools`. The Field monitor quickstart for Claude Managed Agents lists two tool entries in its `agent.md`: `agent_toolset_20260401` and an `mcp_toolset`. The second identifies its MCP server through `mcp_server_name`, whose value matches the `name` declared under `mcp_servers`. The template uses `notion` in both places:

```yaml
mcp_servers:
  - name: notion
    type: url
    url: https://mcp.notion.com/mcp
tools:
  - type: agent_toolset_20260401
  - type: mcp_toolset
    mcp_server_name: notion
```

After a rename, set `mcp_server_name: team-notion` so the pair still matches. The `agent_toolset_20260401` entry has only a `type` and names no server, so it stays unchanged.